# Questions and answers: how to apply to the Cyber Verification Program

**Where does an application to Anthropic's Cyber Verification Program (CVP) start?**
It starts in the Verification Portal, at portal.anthropic.com/programs. The portal covers verification, the tier, any evidence the tier requires, and the program terms. CVP has three tiers: Defense Access, Red Team Access, and Specialized Access.

**Does it matter whether I verify as a business or an individual?**
Yes, the type of verification affects your application, so choose with care.

**Who verifies as a business?**
Anyone applying for a company, nonprofit, university, government team, or other organization does.

**Can an organization on a Team plan apply for Red Team Access?**
No. Applications for Red Team Access or Specialized Access have to come from a Claude Console or Claude Enterprise organization.

**What can an individual apply for?**
People applying for themselves, for example open-source maintainers, bug bounty hunters, and independent researchers, are limited to Defense Access. A Pro, Max, Ultra, Team, Enterprise, or API plan can be used to apply for that tier.

**I use Claude Code directly through Anthropic. What are the steps?**
The steps are the same for Claude, Claude Code, and the Claude API. Sign in to the Verification Portal with your Anthropic account, or create an account and set up billing if you have none. Pick "Cyber Verification Program" from the list of programs, click "Apply," and fill in the application. Finish by accepting the terms and submitting.